**Managing session-scoped scheduled tasks in Claude Code**

Session-scoped scheduled tasks, the prompts Claude runs on a schedule within a Claude Code session, can be listed or cancelled by asking in natural language:

```text
what scheduled tasks do I have?
```

```text
cancel the deploy check job
```

You can also reference the underlying tools directly: `CronList` lists tasks and `CronDelete` cancels one by ID.